For Claude Opus 4.8, the size limits are 1M tokens of context window and 128K tokens of maximum output. The 128K figure is the limit on the synchronous Messages API. As for formats, Claude Opus 4.8 takes both text and images as input, while the output it returns is text.